**Q: I assumed the Claude add-in for Excel keeps my gateway token in the OS keychain like Claude Code does. If so, can I just paste my cloud provider key in there?**

No on both counts. Claude for Microsoft 365 runs in a sandboxed iframe inside the Microsoft applications, so it cannot use your operating system's keychain the way Claude Code does. On the LLM gateway path, your credentials are stored locally in the browser's localStorage within that sandboxed iframe. They are not synced to Anthropic's servers. Given where the credentials are kept, enter only a token issued by your gateway, which your IT team provides, and never a raw cloud-provider credential.